If a person's account in QuickBooks, PayPal or HubSpot can't open certain data, Claude can't see that data either. Its view of each connected tool matches the view of the user's own account, so connecting a tool does not expose anything beyond existing access. That is how permissions behave with the Claude for Small Business plugin, whose workflows read from a business's tools on the user's behalf.